**I've used Redocly CLI for years to bundle and split specs. I assume the Redocly plugin for Claude covers those operations?**

It does, through the `redocly-cli` skill. That skill in the Redocly plugin is used when a user wants to lint, bundle, split or join an API description, or to apply decorators or overlays. Its scope is Redocly CLI for four description formats, namely OpenAPI, AsyncAPI, Arazzo and Overlay, and it extends to Markdown docs as well. Implementing a new lint rule to enforce a convention is assigned to another skill in the plugin, `redocly-lint-rules`.